Before shipping a warehouse stock-audit agent that hands shelves of records to copies of itself, a Python developer wonders whether delegation has to be switched on with an extra HTTP header, and drafts a wrapper to inject one.

The wrapper isn't needed. Claude Managed Agents is in beta, and the SDK sets the `managed-agents-2026-04-01` beta header automatically on all `client.beta.agents.*` and `client.beta.sessions.*` calls. Multiagent sessions, in which a coordinator agent delegates to other agents, require no additional header. Delegation is configured through the agent's `multiagent` block:

```python
agent = client.beta.agents.create(
    name="Stock auditor",
    model="claude-opus-5-6",
    system="Delegate independent batches of records to copies of yourself. When hundreds of records need checking, start a workflow run.",
    multiagent={"type": "multiagent_20261001",
                "subagents": {"type": "enabled", "predefined_agents": [{"type": "self"}]},
                "workflows": {"type": "enabled"}},
)
```

The call carries no header argument, because the SDK has already attached the beta header.